A contractor building a desktop video feature for a language school hits one failure after another: silent callbacks, numeric error codes, a black preview. She wants a single reference that matches each symptom to a cause and a fix.

The Zoom plugin has one. It lives at `partner-built/zoom-plugin` in Anthropic's knowledge-work-plugins GitHub repository and is a Claude plugin for planning, building and debugging Zoom integrations. Its video-sdk skill contains a file titled "Common Issues", a quick diagnostic guide for Zoom Video SDK Windows problems, at `skills/video-sdk/windows/troubleshooting/common-issues.md`.

The guide opens with a checklist of symptoms, likely causes and solutions. Tables follow for `ZoomVideoSDKErrors` codes, auth errors, session errors and subscribe fail reasons. After those come fixes grouped by category, including session, video and audio issues, with C++ snippets for many of them.